**`web_search` path suffixes: forbidden characters**

`web_search` domains in Claude Managed Agents (beta header `managed-agents-2026-04-01`) may end in a path suffix; `web_fetch` domains may not. The path must be free of spaces, `?`, `#`, `$`, `,`, `|`, `^` and `!`. A valid Python SDK entry:

```python
{"name": "web_search", "allowed_domains": ["example.com/blog"]}
```

Plain hostnames remain the preferred form. The search provider treats a path suffix as a URL pattern, not as a strict host rule.